An exposed Tunnels API key widens the leak response for research preview MCP tunnels in Claude Enterprise, because each tunnel's **Beta token** is then treated as exposed too. An Owner revokes the active keys with **Manage keys** under **Tunnels API** first. After that, the Owner rotates each Beta token, which has no **Revoke** option, and contacts the Anthropic account team. Rotation disconnects the tunnel clients that use the token, and this happens on every tunnel whose Beta token is rotated.